N/N passes on the untouched original code, plus one caught failure for every injected mutation: these are the two results that show a migration judge works in the Claude Code Migration Kit. The judge is the harness that evaluates old and new code on equal terms. If it fails on the original, the harness itself has the bug. If it misses hand-made breakage, such as flipping a comparison, dropping an error path or changing an output format, it is "a green light wired to nothing." Both runs are required by the validation step of `prompts/00b-judge-setup.md`.